**Q: The Claude Code VS Code extension saved my bug report in `~/.claude/feedback-bundles/`. I figured it gets uploaded on its own later, so can I just wait?**

Waiting won't deliver it. The extension saves a report in that directory when it runs on a third-party provider or without Anthropic credentials, and in those cases nothing is sent to Anthropic. To get the report there, deliver the archive yourself in one of two ways: send it to your Anthropic account representative, or attach it to a support request. Known API key and token patterns were redacted when the archive was saved. Local saving of reports is available with Claude Code v2.1.284 or later.